**Q: Is it true that the "this is not a finding" disclaimer is supposed to appear on every single output of ip-legal's infringement triage?**

That's right. The infringement-triage skill in Anthropic's claude-for-legal repository calls the statement "This is a triage, not a finding of infringement or non-infringement" the loudest guardrail in the plugin. It tells Claude to say it at the top of every output, and not to drop or soften it.

The skill gives its reason: a conclusion that something does or does not infringe is a legal opinion. Such an opinion requires an attorney's judgment on the facts, the scope of the claim or right, the relevant jurisdiction's law and the likely defenses. The triage identifies the factors and flags those that matter most, and it stops short of concluding.